**If token counting is free, is it also unlimited?**

*We're on the Build tier and expect bursts near 12,000 counts a minute.*

Free, yes; unlimited, no. Claude's token counting endpoint has no charge, but it's subject to a requests-per-minute (RPM) limit that depends on your usage tier:

| Usage tier | RPM |
| --- | --- |
| Scale | 20,000 |
| Build | 10,000 |
| Start | 5,000 |

Bursts of 12,000 per minute exceed the Build tier's 10,000 RPM, though they would fit within the Scale tier's 20,000. You can spread the calls out to stay under your cap, or request higher limits. This allowance is separate from the rate limits on message creation, so only counting calls draw on it.